**I built and pushed the server image for self-hosted Claude Managed Agents. Ready to move on to Helm?**

Two more to go. A Kubernetes deployment uses three images, and you build all of them yourself: the server, the dispatcher (which gives each session a sandbox pod), and the sandbox. From the release archive's top directory:

```bash
docker buildx build --platform "$PLATFORM" -f kubernetes/server/Dockerfile -t "$REGISTRY/cma-server-image:$TAG" --push .
docker buildx build --platform "$PLATFORM" -f kubernetes/dispatcher/Dockerfile -t "$REGISTRY/cma-dispatcher:$TAG" --push .
docker buildx build --platform "$PLATFORM" -t "$REGISTRY/cma-sandbox:$TAG" --push kubernetes/sandbox
```

`REGISTRY` is a registry your cluster can pull from, `PLATFORM` is the nodes' architecture, and `TAG` is the release's version. The sandbox build has no `-f` flag and ends with `kubernetes/sandbox` instead of `.`.